To show a small business owner what they are committed to in the days ahead, the report built by Anthropic's business-pulse skill includes this week's customer meetings, deadlines and important holds. It adds a forward-looking view of the next 7 days, where events with outside parties are highlighted. Both views make up the Commitments section and are read from Google Calendar with the `list_events` tool. The skill ships in the Small Business plugin, in the anthropics/knowledge-work-plugins repository on GitHub.